**The edit succeeded. Am I done?**

*My handler returned "Successfully replaced text" and Claude said the bug is fixed. Can I treat that as confirmation?*

Check it yourself first. After Claude changes a file with the text editor tool (`str_replace_based_edit_tool`), the Claude API tool for viewing and modifying text files, you should verify the change by running tests or checking that the code still works as expected.

A success message from your handler shows that the replacement was written, which is a different thing from the program working. If the project has tests, run them after the edit. For Python files, a syntax check with `ast.parse` is one lightweight check. The tool's commands run in your own environment, so the verification step can be added in the same application code that applies the edits.